**Q: To move a vault credential from header to body injection in the road trip planner quickstart, I assume I rotate the key and redeploy?**

Neither is needed. `injection_location`, the field that controls where the placeholder may be swapped for the real key, changes on the live credential with one `ant` CLI call. The vault ID comes from `claude-lock.json`, and the credential ID comes from listing the vault's credentials and filtering on `.auth.secret_name`:

```bash
vault=$(jq -r '.resources["./vaults/roadtrip-planner.yaml"].id' claude-lock.json)
nps=$(ant beta:vaults:credentials list --vault-id "$vault" --format jsonl | jq -r 'select(.auth.secret_name == "NATIONAL_PARK_SERVICE_API_KEY").id')
ant beta:vaults:credentials update \
  --vault-id "$vault" \
  --credential-id "$nps" \
  --auth '{type: environment_variable, injection_location: {header: false, body: true}}'
```

In this Claude Managed Agents demo, that particular flip deliberately breaks National Park Service calls, since NPS accepts its key only in a header.